`results.jsonl` and `errors.jsonl` are the two output files of a runner for a Claude API eval, and one question divides them: did the attempt produce a scorable output? Attempts that did are rows in `results.jsonl`. Attempts that never did go to the `errors.jsonl` sidecar, where each entry carries a failure class. The classes are harness/serving error, timeout, and served-model mismatch, the last meaning that a different model than the requested one served the call.